A startup's technical lead is preparing to open the team's agent to outside users. She asks what her cluster needs in order to download the images, and whether the demo's login tokens are good enough.

The Kubernetes tier of the Claude Agent SDK hosting cookbook covers both as things that vary by environment. For the images, the cluster's nodes need pull credentials for the registry. The listed ways are `imagePullSecrets`, IRSA/Workload Identity, or a public registry.

The tokens are not enough. `GATEWAY_TENANTS` is a static map from bearer tokens to tenants, and it is only a stand-in for real credentials, with no issuance, rotation or revocation. TLS and auth belong in front of the gateway, the service that receives session requests. The cookbook says to put an identity provider (IdP) or API gateway there before exposing the deployment publicly.